**Briefing: Smart Reports MCP for Claude Enterprise**

Anthropic's Claude changelog entry of Dec 17, 2026 announced that Smart Reports MCP was available in beta. The entry lists the product as Claude and the account type as Enterprise.

*What it does.* Smart Reports MCP gives admins on Claude Enterprise a conversational way to learn about usage. An admin opens a regular chat and asks Claude how the organization uses Claude. The admin can also compare those answers with data from their own connectors. The changelog's example of such a connector is a CRM, a customer relationship management system.

*Which organizations have it.* The beta is for eligible Claude Enterprise organizations. The word "eligible" is a condition: the announcement limits the beta to those organizations and does not extend it to every Claude Enterprise organization.

*Which people can use it.* Three groups are named:

- Owners
- admins
- custom roles with Analytics access

For a custom role, Analytics access is the qualifying condition.

*Default state.* Smart Reports MCP is off by default. An eligible organization therefore does not have it running just because the beta was announced, and it has to be turned on before anyone can ask Claude usage questions through it.